No API keys to obtain and no setup to perform: that is what the Claude marketplace listing claims for one of its code search plugins. The plugin in question is KARP Inspector Lite, which brings semantic codebase search to Claude Desktop and, in the words of its listing, requires "Zero API keys, zero setup."